# Automatic or Manual: Two Ways to Release the Claude Agent SDK for Python

The `claude-agent-sdk` package, built from the repository anthropics/claude-agent-sdk-python, bundles the Claude Code CLI. Its two release flows differ in how they start and how the version number is chosen, and they finish in the same reusable workflow, `build-and-publish.yml`.

| | Automatic | Manual |
|---|---|---|
| Trigger | A bundled CLI version bump pushed to `main` | The GitHub Actions UI |
| Calling workflow | `auto-release.yml` | `publish.yml` (Actions → Publish to PyPI) |
| SDK version | Patch number in `_version.py` incremented, e.g. `0.1.24` → `0.1.25` | Entered by hand with no leading `v`, e.g. `0.2.0` |
| Checks first | The `Test` workflow must succeed | Full test suite on Python 3.10–3.13, plus lint checks |

**When only the bundled CLI version changes,** the automatic path applies, and it is the most common one. A commit updating `_cli_version.py`, with the message `chore: bump bundled CLI version to X.Y.Z`, goes to `main`. After `Test` passes, `auto-release.yml` starts through `workflow_run`, verifies both the commit message and the change to `_cli_version.py`, computes the next patch version, and calls `build-and-publish.yml`. Every such CLI bump produces an SDK patch release.

**When a specific version number is needed,** the manual path is the one to use. Examples are a minor or major bump, or a release of changes that are not a CLI bump. A maintainer clicks **Run workflow** on Publish to PyPI and enters the version. If the tests and lint checks succeed, `build-and-publish.yml` checks the version and then builds, publishes, pushes, tags, and creates a GitHub Release.